**Q: Our models come through a cloud vendor rather than a claude.ai plan. How do I point Claude Code at that, and is there any guided setup?**

For Amazon Bedrock, Google Cloud's Agent Platform, or Microsoft Foundry, set the environment variables that the provider requires before you run `claude`. There is also a guided route for two of the three. At the Claude Code login prompt, select **3rd-party platform**, which launches an interactive setup wizard for Bedrock and Agent Platform. The wizard covers those two providers, so if your organization is on Microsoft Foundry, use the environment variables and have them in place before starting Claude Code.